**Q: I found a file called policy_manual.md in Anthropic's claude-cookbooks repo, headed "Acme Insurance — Auto Claims Adjudication Manual (Internal)". Is that a real insurer's rulebook?**

No. The file `cost_optimization/assets/policy_manual.md` in the GitHub repository anthropics/claude-cookbooks is sample data. Acme Insurance is a fictional company, and its internal auto claims adjudication manual was made up and kept as an asset in the cookbook's `cost_optimization` folder. It looks authentic because it carries details such as the document ID CLM-ADJ-2024.3 and an "Internal Use Only — Claims Operations" classification. Its rules, exclusion codes, deadlines and thresholds, such as the 60-day window for appealing a denial or the code EXCL-12 for misrepresentation and fraud, are illustrative content and do not describe real insurance policy.